An owner of a small advisory practice already does much of her writing in Claude and wonders whether the planning engine her firm relies on can be reached from there too. The Conquest MCP Server is the plugin that answers this. It is listed in the Claude marketplace, where an "Add to Claude" link appears on its page, and it connects Conquest to Claude. The listing describes it as "Conquest's verifiable AI financial advice engine in Claude" and names three uses: creating plans, reviewing client goals and applying SAM strategies, "right where you work." SAM stands for Strategic Advice Manager®, which is Conquest's AI expert system. For this owner, the connection would put plan creation, goal reviews and strategy work inside the same Claude workspace she already uses.